Genealogy hobbyists upload scans of old census ledgers to a family history site, where rows of cramped handwriting fill each page. The site's developer wants Claude Fable 5.1 to take a closer look at one row or cell when a question depends on it, much as a person would reach for a magnifying glass.

An image-cropping tool does this. It returns a chosen region of the image, cropped and enlarged, which lets Claude Fable 5.1 examine specific details in more depth. It also scales test-time compute, the computation spent while answering, with image tokens. The tool helps on its own, while the full benefit on complex visual inputs comes from running the model as an agent with a container that holds the raw images and libraries such as PIL and OpenCV.